**`tool_use_id` and the other three fields of an invalid-input result**

`tool_use_id` ties an error `tool_result` to the Claude tool call whose streamed input failed to parse under fine-grained tool streaming (`eager_input_streaming`). Alongside it go `type`, `is_error` and `content`:

```json
{
  "type": "tool_result",
  "tool_use_id": "toolu_01A09q90qw90lq917835lq9",
  "is_error": true,
  "content": "{\"INVALID_JSON\": \"<the unparseable input you received>\"}"
}
```

The `content` value is a string holding a serialized wrapper object. Produce it with a JSON library instead of joining strings, so that quotes and other special characters in the bad input are escaped correctly. A strict tool call whose block stays open gets no such result and is omitted from the next request.